**Q: Which identifiers does Claude leave out of a Schwab read?**

The Schwab read rules in Anthropic's Claude for Financial Advisors plugin list them. Claude is told never to return a position ID, lot ID, transaction ID, alert ID or feed ID. A taxpayer ID is excluded too, even in masked form.

Bank account numbers are handled differently. The counterparty on a money movement, meaning the party on the other side of it, can include a bank account number. In that case Claude returns the counterparty's name and masks any account number that appears in it.